**Will a bulk invite run starve my nightly member sync?**

*Two jobs hit the Admin API for our Claude Enterprise organization: one reads members, one sends invitations. I figure every invitation eats into the same per-minute budget as the reads. Right?*

No, invite creation is metered separately. `POST /v1/organizations/invites` has its own limit of 1,200 requests per hour, which applies instead of the shared limit. The other Admin API endpoints draw on one common allowance of 100 requests per minute for each organization, and your member sync falls under that one.

So the call that creates an invite does not reduce what the sync can do. Other calls made by the invite job, such as listing invites, do count toward the 100 per minute. Exceeding either limit returns 429 Too Many Requests.